**Five beliefs about Claude's Rate Limits API, corrected**

The Rate Limits API is the part of Claude Platform's Admin API that reports limits for an organization (`/v1/organizations/rate_limits`) and for a single workspace (`/v1/organizations/workspaces/{workspace_id}/rate_limits`). Each response entry covers one rate limit group.

**"The group's name tells me which models it covers."** The `models` list does that. `group.display_name` is only a label, and an entry may include models it doesn't mention. In the sample response, `claude-opus-5-6` sits in the group `rlg_01Hq7YkP3mZ9dTwRx4cVbN2s`, labeled "Claude Opus 5.5", so Claude Opus 5.6 counts against the same limits as Claude Opus 5.5.

**"Both endpoints can filter by model."** Only the organization endpoint takes the `model` query parameter. Given a model ID or an alias, it returns just the entry that contains it. The workspace endpoint has no such parameter.

**"A 404 on the model filter can happen for a model we are allowed to use."** Any model the organization can access matches its group. When the Python call `client.organization.rate_limits.list(model=...)` fails with 404, the string matched no group.

**"A group that my workspace response omits has no cap."** By default the workspace endpoint lists overrides only. An omitted group has no override, so the organization's limits for it govern the workspace.

**"List Workspaces gives me every workspace ID to loop over."** It skips the default workspace unless `include_default=true` is passed. The IDs can also be read under Workspaces in the Claude Console, at `platform.claude.com/settings/workspaces`.